**Q: I record phase durations from the live stream. Can I count on an end event for every start, including runs that time out?**

Yes, with one caveat about where you read it. Claude Managed Agents (beta) guarantees that every phase of a dynamic workflow run that starts also ends. If a phase is still open when the run ends, its `workflow_run.phase_ended` comes before the run's `workflow_run.status_ended`, whatever the result.

The caveat is archiving. Once the session has been archived, neither of those events arrives on the stream, so a stream-only recorder would be left with an unclosed phase. List the session's events to read them. Pair each end with its start through `phase_started_id` when you compute the durations.